**Q: Cleanest way to route different session events to different handlers?**

*My Go service reads a Claude Managed Agents event stream. Messages, tool activity and status changes all come through the same loop, and I want a separate branch for each without it getting messy.*

Use a type switch on `AsAny()`. Each streamed event in the Anthropic Go SDK is a union value, `anthropic.BetaManagedAgentsStreamSessionEventsUnion`, and calling `AsAny()` on it lets you switch on the concrete event type:

```go
current := stream.Current()
switch event := current.AsAny().(type) {
case anthropic.BetaManagedAgentsAgentMessageEvent:
    for _, block := range event.Content {
        fmt.Print(block.Text)
    }
case anthropic.BetaManagedAgentsAgentToolUseEvent:
    fmt.Println("tool:", event.Name)
}
```

Inside each case, `event` has that case's type, so its fields are available directly. Here `stream` comes from `client.Beta.Sessions.Events.StreamEvents`. Add further cases for the idle, error and terminated session events.